**Q: My session with the clinical-trial-protocol-skill got cut off halfway. I believe I can restart it and it picks up where it stopped. Is that right?**

That is right. If the clinical-trial-protocol-skill from Anthropic's anthropics/life-sciences repository is interrupted, restarting it automatically resumes from the last completed step. The skill keeps its data as "waypoints", which are JSON and markdown files in the `waypoints/` directory. When `waypoints/intervention_metadata.json` exists at startup, the welcome message shows the protocol in progress:

```
✓ Found existing protocol in progress: [Intervention Name]
  Type: [Device/Drug]
  Completed: [List of completed steps]
  Next: [Next step to execute]
```

You see the intervention's name, whether it is a device or a drug, which steps are finished and which one runs next.